**Does an open shell pick up a new Okta token?**

Overwriting a token file is how a newer Okta JWT reaches a command-line session that has been federated to the Claude API for hours. This works because the `ant` CLI reads the file anew for every Workload Identity Federation exchange. A long-running shell should therefore have a timer that fetches a token from Okta and writes it to that file. The file's path is the value of `ANTHROPIC_IDENTITY_TOKEN_FILE`.